**Session archiving compared with session deletion**

Session archiving in Claude Managed Agents (beta) blocks any new events and leaves the history in place. Session deletion goes much further: it is permanent, and it removes the session record, its events, and its sandbox, the environment where the agent's tools ran. Archive when you want the session shut, and delete only after you have no further use for the history. Neither operation works on a session that is still running.